**Three teams, three platforms, one PDF feature**

A company's three product teams all send PDFs to Claude in a `document` content block, whose source is a URL, base64-encoded data or a Files API `file_id`. The usual guidance is a URL for a file hosted online, base64 for a local file or one without a URL, and `file_id` for a file that is large or used repeatedly. The platform comes first, however, because it determines which sources are on offer.

**The claims team** runs on Claude Platform on AWS. PDF support is stable there with no listed source restriction, just as on the Claude API and on Claude Models on Google Cloud (Anthropic managed). The team picks a source file by file.

**The research team** uses Amazon Bedrock, so even papers that are hosted online must be encoded and sent as base64. The same base64-only rule covers Amazon Bedrock (bedrock-runtime) and Claude Models on Google Cloud (Google managed).

**The sales team** works on Microsoft Foundry and queries one large catalog daily. That pattern suits `file_id`, which Foundry accepts only with a Hosted on Anthropic deployment.

All active Claude models process PDFs. The supported list, grouped by name:

| Group | Model IDs |
| --- | --- |
| Fable | `claude-fable-5-2`, `claude-fable-5-1`, `claude-fable-5` |
| Mythos | `claude-mythos-5-2`, `claude-mythos-5-1`, `claude-mythos-5`, `claude-mythos-preview` |
| Opus | `claude-opus-5-6`, `claude-opus-5-5`, `claude-opus-5`, `claude-opus-4-8`, `claude-opus-4-7`, `claude-opus-4-6`, `claude-opus-4-5-20251101` |
| Sonnet | `claude-sonnet-5-6`, `claude-sonnet-5-5`, `claude-sonnet-5`, `claude-sonnet-4-6` |
| Haiku | `claude-haiku-5-5`, `claude-haiku-4-5-20251001` |